**Closing a policy gap with a proposed redraft**

To close a gap in a policy, Anthropic's Claude for Legal offers a marked-up redraft that goes to the policy owner as a proposal to review. The source documents are not edited directly. The command that generates this markup is `/regulatory-legal:policy-redraft`, and the agent behind it is called Policy Redrafter, one of the named agents in the `regulatory-legal` plugin.